**The three `SetupCheck` statements of the transcripts role**

`SetupCheckWritesItsProbe`, `SetupCheckListsItsProbe` and `SetupCheckRemovesItsProbe` let the transcripts role handle a probe object in the Amazon S3 Terraform file for Enterprise Frontier Safeguards (EFS). All three require the source identity `anthropic-efs-transcripts-check` and reach only `transcripts/test-setup/*`. The write (`s3:PutObject`) must use SSE-KMS with the bucket's key ARN and carry `If-None-Match`. Listing uses `s3:ListBucketVersions`, and cleanup is:

```hcl
{
  Sid       = "SetupCheckRemovesItsProbe"
  Effect    = "Allow"
  Action    = ["s3:DeleteObject", "s3:DeleteObjectVersion"]
  Resource  = "${local.bucket_arn}/transcripts/test-setup/*"
  Condition = { StringEquals = { "aws:SourceIdentity" = "anthropic-efs-transcripts-check" } }
},
```

The published copy is review-only; customers run the **Connect storage** dialog box's file.